**A crash on the first element of an empty list**

A developer at a publishing house wrote a small catalog that shows a badge beside each file that editors upload to claude.ai. The code checks that the classification lookup succeeded, then reads the first item of the list. It crashes on some files because the list has no items.

The catalog reads `purview_sensitivity_labels` from the Compliance API, which reports Microsoft Purview sensitivity labels (MIP labels) in beta for Claude Enterprise organizations. A `type` of `found` means that `labels` lists up to 16 labels that Anthropic found. That list can be empty, and it can be incomplete, so this response is valid:

```json
{"purview_sensitivity_labels": {"type": "found", "labels": []}}
```

The fix is to loop over `labels` instead of indexing into it, allowing for zero to 16 entries. The badge text should say "labels found" and avoid presenting the list as everything the file carries.